**Why doesn't my old Admin API key reach the Activity Feed after enabling the Compliance API?**

*We turned on the Compliance API in the Claude Console today. I expected our existing `sk-ant-admin01-` key to pick up access automatically.*

It won't. A Console Admin API key receives its Compliance API scopes at the moment of creation and never gains any afterward, so timing decides what it reaches.

For the Activity Feed, which uses `read:compliance_activities`, the key must be created while the Compliance API is on for the organization. For Safety Cases and Safety Notices, it must be created while the Safety Cases API is available to the organization. Your key predates enablement, so create a new Admin API key now that the Compliance API is on.